**My runner for a `/claude-api build-eval` eval nests tool calls inside the assistant's turn when it writes transcripts. That's the expected trace format, right?**

No. In the trace files (`traces/<id>_rep<k>.json`, the per-case transcripts that the eval report reads), each tool call is a turn of its own. Give it `role: "tool_call"`, put the tool's name in `name`, and put the arguments in `content` as a pretty-printed JSON string. Extended thinking that preceded the call goes in the optional `thinking` field on that turn. The tool's output follows as a separate `role: "tool_result"` turn with string `content`:

```json
[
  {"role": "tool_call", "name": "get_quote",
   "content": "{\n  \"symbol\": \"AAPL\"\n}",
   "thinking": "Need the current price."},
  {"role": "tool_result", "content": "{\"price\": 187.42}"}
]
```

Both `content` values here are strings containing JSON, not nested objects.